**Q: Should I be using `instanceof` and casts to tell a thinking block from a text block in a Claude response? Java SDK.**

No casts are needed, because `ContentBlock`, the element type of a response's `.content()` list, offers two ways to narrow itself to a variant.

The first uses `Optional<T>` accessors, `.thinking()` and `.text()`, with `.ifPresent(...)` or `.stream().flatMap(...)`:

```java
response.content().stream()
    .flatMap(block -> block.text().stream())
    .forEach(textBlock -> System.out.println(textBlock.text()));
```

The second uses a boolean check paired with an unwrap, such as `isThinking()` and `asThinking()`:

```java
for (ContentBlock block : response.content()) {
    if (block.isThinking()) {
        System.out.println(block.asThinking().thinking());
    }
}
```

Keep the check in the second form. `asThinking()` throws when the block is any other variant, whereas the `Optional` accessors let the code skip blocks that don't match.